Accessibility mobility devices are allowed at Code with Claude 2026, but motorized recreational devices, skates, skateboards and bicycles are not. Drones, balloons and other inflatables, adhesives, and noise-makers like megaphones or portable speakers are also banned. The same goes for restraints such as zip ties, chains and handcuffs, for flags, banners, signs or handouts meant for demonstration or distribution, and for clothing or items that show offensive images or language. The Code with Claude Code of Conduct sets out these bans in its list of prohibited items.